**We use Claude Mythos 5 and want to move our summarization calls to InvokeModel on Bedrock. Any catch?**

Yes, Claude Mythos 5 isn't listed there. On Amazon Bedrock (bedrock-runtime), on-demand compaction is in beta through the InvokeModel API, and its Mythos coverage is Claude Mythos 5.1 and 5.2 only. Claude Mythos Preview is missing as well.

The rest of the bedrock-runtime list is Claude Haiku 5.5; Claude Sonnet 4.6, 5, 5.5 and 5.6; Claude Opus 4.6, 4.7, 4.8, 5, 5.5 and 5.6; and Claude Fable 5, 5.1 and 5.2. With InvokeModel, send the `compact-2026-09-04` beta in the request body. If you need to stay on Claude Mythos 5, Amazon Bedrock's Messages API does list it for on-demand compaction.